**I thought session transcripts were temporary. Doesn't that make dreaming a zero-retention feature?**

No on both counts. In Claude Managed Agents, sessions are stateful resources, and their transcripts persist until you delete them. A dream, which is the job where Claude curates a memory store, takes those past transcripts as input.

Dreams are not eligible for zero data retention (ZDR). One exception exists: self-hosted Managed Agents under Legacy ZDR. Outside that arrangement, treat Dreams as non-ZDR, and remove a transcript by deleting it yourself when you no longer want it kept. The feature is in research preview on the Claude API.